**Q: Dynamic workflows are enabled on my Claude Managed Agents agent. Is the config setting all I need, or is there another step?**

One more step remains, and it's in the prompt. In Managed Agents (beta), the `workflows` setting gives the agent the ability to start a workflow run, which suits work with many pieces, such as hundreds of documents. The setting doesn't say when to do so. That job belongs to a line in the agent's `system` prompt, and workflows shouldn't be on without one. For example:

```
Start a workflow run when a task covers hundreds of documents. Handle smaller tasks without one.
```

Make the line conditional, as this one is. The `multiagent_20261001` type enables `workflows` by default, so agents of that type need the line unless you disable workflows.